**Which of our changes could make a deprecated parameter break?**

*I run release management for a team on the Claude API. We have always treated a model swap as low risk for the request format and only audit fields when the API version changes. Is that enough?*

It misses half of the risk. A deprecated request parameter can stop working by two separate routes: a new model can reject it, or a new API version can remove it for every model. A model swap therefore deserves the same field audit as a version change.

`temperature`, `top_p` and `top_k` went through both. Claude 4.7 and later models and Claude Mythos Preview answer non-default values with a 400 error on API versions before `2026-10-21`, and version `2026-10-21` removed the parameters outright.